**Reference: the 14 tools of Gainsight (CS), sorted by name**

The Claude marketplace page at claude.com/marketplace/plugins/gainsight-cs presents Gainsight (CS), a direct connection between Claude and Gainsight CS, under the line "Query, write back and automate with real-time CS data." The page names 14 tools. The grouping below follows the verb that begins each name.

| Opening verb | Count | Tools |
|---|---|---|
| `manage` | 2 | `manage_cockpit_actions`, `manage_success_plan_actions` |
| `resolve` | 3 | `resolve_user`, `resolve_company`, `resolve_relationship` |
| `get` | 4 | `get_records`, `get_activity_types_config`, `get_object_metadata`, `get_picklist_values` |
| `fetch` | 3 | `fetch_timeline_activity_list`, `fetch_cta_list`, `fetch_success_plan_list` |
| `create` | 1 | `create_timeline_activity` |
| `run` | 1 | `run_query` |

Alongside the tool names, the listing describes what Claude can change. It says that Claude takes action with write-back to Gainsight, that is, by sending changes into Gainsight itself. Success plans can be built, activities logged, CTAs managed and records updated. Several of those subjects also appear in the tool names: two tools mention success plans, one mentions CTAs and three mention activities.

The listing also claims that Gainsight (CS) powers workflows that are autonomous and run over multiple steps. It gives four uses for them: risk escalation, renewal playbooks, QBR prep and expansion plays.